**Q: I've been adding up `totalTokens` from each finished subagent in my Python Agent SDK app to see how much the whole subagent run consumed. The name says total, so that should work?**

The name is misleading for that purpose. In the output of the `Agent` tool, the built-in tool that launches subagents, Claude Code fills both `totalTokens` and `usage` from the subagent's final API request, not from the whole run. A subagent that made many requests reports only the last one in those two fields. This covers the values inside `usage` too, such as `input_tokens` and `output_tokens`. Both fields belong to the variant whose `status` is `"completed"`, which you read from `UserMessage.tool_use_result`. Label them as last-request figures in your logs.